Listing group members, fetching artifacts or reading user preferences through the Claude Compliance API fails with a 403 `permission_error` if the key lacks a suitable scope:

```text
Missing required scopes. Got: ['read:compliance_activities'] Needed one of: ['read:compliance_user_data', 'read:org_audit']
```

`Got:` shows what the key carries, and `Needed one of:` shows what would be accepted. Reads of chats, messages, files, projects, sessions and organization users follow the same rule. Any of them is authorized by a key holding `read:compliance_user_data`, or else `read:org_audit`.